Stopping at the right point in a Claude Platform Compliance API listing takes one of two tests. A list of groups or projects, or a pass over the Activity Feed, is finished when the response reports `has_more` as `false`. A list of sessions, or a session's messages, never includes that field, so a check on it cannot detect the end. For those session endpoints the final page is the one whose `next_page` comes back `null`.